A failed join in a Zoom Video SDK for Web app commonly has one of three causes, as the Zoom plugin's reference lists them. If the host has not yet started, the app should display a "waiting" message and retry; this appears as `Session does not exist`. If the user refused the camera or microphone, asking for permission again is the remedy for `Permission denied`. An expired or malformed JWT calls for a newly generated signature and is reported as `Invalid signature`.